**What is Salesforce in Claude, and whose permissions does it act under?**

Salesforce in Claude is a beta that Anthropic announced on its Claude for sales page. In it, Claude works from a seller's book of business and has 37 pre-built skills available. Anthropic describes those skills as covering everything from renewal prep to meeting follow-up. On permissions, the answer is the seller's own: every action lands back in Salesforce under the permissions that the seller already has.